# Forward and backward: why the two directions of a release change differ

Self-hosted Claude Managed Agents can obtain an OAuth access token for each agent through workload authorization grants (WAG), a beta feature. The server signs a short-lived JWT that identifies the agent, then trades it at the authorization server that protects an MCP server. A `wag` credential in a vault ties this process to one MCP server URL. Once grants are in use, upgrades and rollbacks call for different preparation.

Moving forward is mostly a matter of communication. Before an upgrade, the operator checks the new release's `CHANGELOG.md` for changes to grants. The administrator of every authorization server then needs to hear about those changes.

Moving backward involves three hazards.

The first is lost state. A restore can remove a `wag` credential, and sessions don't stop calling the MCP server when that happens. They call it with another credential or with none. The preparation is to save the API's record of each active `wag` credential before the rollback, using a caller that can read every vault, such as an `admin`. The documentation in the archive of the release being left holds the full steps.

The second is revived state. An old release's files can bring back access that was removed, along with an earlier signing key. Both kinds of change have to be repeated in those files before the old release starts.

The third is a missing feature. Release 0.17 and every earlier release lack grants. A server on one of them can't start while `agent_identity.wag` is set.